# Worked Example: Two Numbers from the Zoho Books Connector

The month-end-prep skill in Anthropic's small-business plugin has Claude read figures from the Zoho Books connector during a month-end close. This example works through two of them: the financial year end and a month's invoiced total.

**The year end.** Claude calls `get_organization`, whose response includes `country_code`, `currency_code` and `fiscal_year_start_month`. Suppose the last field holds `3`. Counting starts at zero, with `0` standing for January, so `3` is April. The year end is the final day of the month preceding the indexed one, which here is 31 March. Reading `3` as March would put the year end a month too early.

| `fiscal_year_start_month` | Year starts | Year ends |
|---|---|---|
| `0` | January | 31 December |
| `3` | April | 31 March |
| `6` | July | 30 June |

**The invoiced total.** Suppose the owner cannot export the Profit and Loss report, which the connector does not expose. The skill allows a stand-in: invoiced revenue minus recorded expenses for the same date range. For the revenue figure, Claude calls `list_invoices` with `date_start`, `date_end` and `response_option=3`. According to the skill's Zoho Books reference, that option returns count and totals only, so the sum comes cheaper than it would from listing each document. Claude then subtracts the expenses from `list_expenses` and labels the result "invoiced minus recorded, not a P&L" everywhere it appears.